A data engineer was scanning the changes in one repository when the run halted. Since then her session has moved to a different folder, and she asks whether the resumed agents will look at the wrong history.

The Claude Security plugin for Claude Code handles this in its continue-scan recipe. When Claude repeats the scan's `Workflow` call with `resumeFromRunId`, it checks two conditions: the call's `mode` is not `scan`, which means the `scan-changes.md` recipe applies, and `pwd` does not print the call's `scanRoot`, the scan's root folder. When both hold, Claude hands on:

```
gitFromCwd: false
```

The reason is that the agents' plain git would otherwise read another folder than the one scanned. The rule does not cover a call whose `mode` is `scan`.